An identical cache hit share does not imply an identical cost. Two context lifecycle levers each ended Anthropic's long triage runs on Claude Sonnet 5, made on August 19, 2026, with 85% of prompt tokens served as cache reads. One of them brought cost down 39% against the no-lever job; its share split into 89% for the first request after a task boundary and 81% elsewhere. The other added 4%, under the 10% threshold for a change. The cheaper lever was the prune, and the one that saved nothing was context editing.